Farah's logistics company runs Claude Code through Amazon Bedrock. At home, her terminal picks up the shipment-report instructions she enabled on claude.ai. At work it doesn't, even after she set `CLAUDE_CODE_SYNC_SKILLS` to `1`.

This is expected. Skill sync, which downloads a claude.ai account's skills into Claude Code terminal sessions, is off in several kinds of session whether or not `CLAUDE_CODE_SYNC_SKILLS` is set:

- a Claude apps gateway session
- a session on a third-party provider such as Amazon Bedrock
- a session with `CLAUDE_CODE_DISABLE_NONESSENTIAL_TRAFFIC` set
- a session in bare mode
- a session started with `--safe-mode`

Farah's work session falls under the second item, so changing the variable has no effect. Anyone else with missing skills can compare their session against the same list before changing other settings.